**Is there a launch flag for ultracode in Claude Code, and is it identical to the slash command?**

There is a flag, and it differs in one respect. Start Claude Code like this:

```text
claude --effort ultracode
```

The session opens with ultracode already on, which means that Claude plans a dynamic workflow, a script orchestrating many subagents, for each substantive task without being asked. Launching this way also sets the effort level to `xhigh`.

Ultracode itself can operate at whichever effort level the session runs at. From v2.1.284, running `/effort ultracode` inside a session turns it on at the session's level, while the launch flag gives you both ultracode and `xhigh`.